**Current fundraising information in Claude**

Someone who asks Claude about donations or donor records in Raiser's Edge NXT usually wants what the database holds right now. Claude can pull that up-to-date information straight from Raiser's Edge NXT in real time. The capability comes from the Blackbaud connector, an integration that depends on Claude's support for remote connectors in order to work.